**The offline `.deb` package of Claude Desktop on 3P: supported systems**

The offline `.deb` package installs Claude Desktop on third-party (3P) on Linux devices whose network can't reach `downloads.claude.ai`. It supports Ubuntu 22.04 or later, on both x64 and Arm devices. Debian isn't supported, even though the package uses the `.deb` format. The offline installer also has no RPM package.